A junior developer named Tobias is writing down the layout of a two-page flat rental form so that text can be stamped onto it. He isn't sure where page sizes go and where the individual blanks go.

In the research-agent demo of `anthropics/claude-agent-sdk-demos`, the PDF skill's FORMS.md defines a `fields.json` file for forms without fillable fields. It has two top-level keys. `pages` is a list with one entry per page, each giving `page_number`, `image_width` and `image_height`, where the dimensions are those of the page image in pixels. `form_fields` is a list with one entry per field.

```
{
  "pages": [
    {
      "page_number": 1,
      "image_width": (first page image width in pixels),
      "image_height": (first page image height in pixels),
    }
  ],
  "form_fields": [
    // additional form field entries
  ]
}
```

Tobias's form needs two `pages` entries, one per page image.